A wedding-planning assistant has a worker that disconnects venues from paying for Claude usage when their contracts end. The worker runs as the right service account, yet the Claude API answers `403`. It reused a token of that account that was limited to one session.

Linked billing in Claude Platform OAuth (a Beta Service) rejects such a token on both of its management calls: the unlink endpoint, `POST /v1/user_profiles/{id}/unlink`, and the status check, `GET /v1/user_profiles/{id}`. Each returns `403` in two cases. Either the caller isn't the operator service account of the app whose client ID appears in `oauth_app_id`, or the caller uses a token of that account that's limited to one session.

The worker needs an operator service account token without the session limit, obtained through Workload Identity Federation from a rule with `workspace:developer`. The `oauth_app_id` it sends must name that account's app.